**Telling incomplete text from incomplete thinking**

To distinguish incomplete text from incomplete thinking in the Claude beta Messages API, read the block's `type`. The value `"incomplete_thinking"` comes with a single content field, the `thinking` string, and identifies a `BetaIncompleteThinkingBlock`. The value `"incomplete_text"` comes with a `text` string plus `citations`, which may be null or may hold an array of `BetaTextCitation` objects, and it identifies a `BetaIncompleteTextBlock`.

```
type: "incomplete_thinking"  ->  BetaIncompleteThinkingBlock
  thinking: string

type: "incomplete_text"      ->  BetaIncompleteTextBlock
  citations: array of BetaTextCitation or null
  text: string
```